Priya has a working demo of a Claude-powered feature on her laptop, and her startup runs its infrastructure on Google Cloud. Her next job is turning the demo into something real customers can use, and she wants technical material aimed at that step rather than at first experiments.

"Build faster with Claude on Google Cloud" fits her situation. It is a technical webinar series from Anthropic and Google Cloud, and it is built for developers who want to move from prototype to production. Both companies are behind the series. Priya can sign up once to receive details for each upcoming session, and she can start with the webinars that are already available on demand, such as "Building agents with Claude on Google Cloud's Vertex AI".